**The Prisma plugin for Claude Code: an overview**

Prisma is one of the plugins listed in the Claude plugin marketplace. It is an MCP (Model Context Protocol) integration that covers four areas of work: Postgres database management, schema migrations, SQL queries and connection string management. Its purpose is to bring natural language database management to Claude Code, so that a developer asks for database work in ordinary sentences.

The plugin connects to Prisma Postgres databases. Over that connection a user can do five things, all through conversational prompts: provision new instances, run schema migrations (changes to the structure of a database), execute SQL queries, analyze data and manage connection strings.

Two MCP servers stand behind these operations, and the plugin configures both of them. One is local and is started with this command:

```
npx prisma mcp
```

The other is a remote hosted server at mcp.prisma.io. The marketplace listing explains the pair by saying that it gives flexibility for local development and for cloud workflows.

On security, the statements come from the listing itself. It says that the integration supports enterprise-grade security with OAuth, and that the integration is compliant with GDPR, HIPAA, ISO 27001 and SOC 2.